**Multiple services in one Claude Code plugin**

The Model Context Protocol (MCP) gives Claude Code plugins structured tool access to external services. The mcp-integration skill in the plugin-dev plugin names three integration patterns. In the Simple Tool Wrapper, a command calls MCP tools while interacting with the user, which suits validation or preprocessing before a call. In the Autonomous Agent, an agent carries out multi-step MCP workflows with no user interaction. The Multi-Server Plugin combines several servers for workflows that span more than one service, as in the skill's example:

```json
{
  "github": {
    "type": "sse",
    "url": "https://mcp.github.com/sse"
  },
  "jira": {
    "type": "sse",
    "url": "https://mcp.jira.com/sse"
  }
}
```

Neither entry contains a credential. This matches the skill's OAuth pattern for SSE and HTTP servers, in which `"type"` and `"url"` are enough. Claude Code runs the OAuth flow itself, the user authenticates in the browser the first time, and no further configuration is required.

Such servers become usable through a five-step lifecycle. First the plugin loads, and then its MCP configuration is parsed. Third, a server process is started for a stdio server, or a connection is established for an SSE, HTTP or WebSocket server; both servers above are SSE, so they take the second route. Fourth, tools are discovered and registered. Finally, commands and agents can call them under names shaped like `mcp__plugin_...__...`.